The author of a stargazing planner is about to hand-write timing wrappers around every Claude call and every telescope-catalog lookup. Her app uses the Messages tool runner, the Anthropic SDK helper that executes her tools and passes the results to Claude, so OpenTelemetry tracing already covers most of that work.

A trace records one request through the system, and each step in it is a span. Her code needs to emit only its own outer span, such as `answer_question`, and call the tool runner inside it. The SDK in her application contributes `anthropic.messages.tool_runner`, `anthropic.custom_tool_use`, and a client span per request, but only after she sets up SDK tracing. The Claude API emits the server spans and the spans beneath them, such as model requests. With both SDK tracing and API tracing set up, the SDK and API spans land in one trace.